A worker that returns an oddly narrow report may have been given an oddly narrow assignment. Checking that takes the opening message the worker received, which is available without a paid turn. For a thread in a Claude Managed Agents (beta) dynamic workflow run, where an agent-written plan splits work among context-isolated threads, the opening message is on that thread's own stream. The event to look for there is `agent.thread_message_received`, and it holds the thread's first input as the workflow supplied it.